**Has anyone at Block spoken publicly about how they use Claude Fable for engineering?**

Yes. On October 8, 2026, Anthropic published a Perspectives interview titled "How Block orchestrates Claude Fable across thousands of pull requests." The interviewee was Bradley Axen, Head of AI Capabilities at Block. He talked with Anthropic about three broad subjects: how frontier models like Claude Opus 5 and Claude Fable 5 have transformed what it means to be an engineer, how Block applies agent orchestration patterns with Fable, and what role safeguards play when every employee has access to frontier models. The conversation also covered how his team evaluates new large language models and how Claude Fable 5 orchestrates company-wide code migrations at Block.